**How to Tell Whether a Claude Retirement Date Applies to You**

Anthropic marks older Claude models as deprecated, meaning they retire soon, or retired, meaning they are no longer available. Three checks tell you what a given date means for your deployment.

**Step 1: Identify your platform.** Anthropic's statuses and dates cover four places: the Claude API, Claude Platform on AWS, Claude Models on Google Cloud (Anthropic managed) and Microsoft Foundry. Two others run their own schedules: Amazon Bedrock and Claude Models on Google Cloud (Google managed). Read the names closely. Claude Platform on AWS follows Anthropic's dates while Amazon Bedrock does not, and the two Google Cloud offerings divide the same way.

**Step 2: On the four covered platforms, check for deprecation.** Two models hold that status:

- Claude Opus 4.5, with alias `claude-opus-4-5` and full ID `claude-opus-4-5-20251101`, retires on Jan 22, 2027. Search your code for both strings.
- Claude Mythos Preview, `claude-mythos-preview`, has no alias, and its retirement date has not yet been announced.

**Step 3: Check for retirement, and note platform differences.** Claude Sonnet 4.5 (`claude-sonnet-4-5-20250929`) shows why the platform matters. It retired on Nov 30, 2026, yet Amazon Bedrock's `bedrock-runtime` continues to serve it. A colleague's working Bedrock integration is therefore no evidence that the model is available on the Claude API.

Avoid inferring status from a version number. Three models share the 4.5 label and sit in three different states: Claude Sonnet 4.5 is retired, Claude Opus 4.5 is deprecated, and Claude Haiku 4.5 is still served.